**The `update_work_item` example in MCP SEP-2322**

`update_work_item` is the Azure DevOps tool that Model Context Protocol SEP-2322 (Multi Round-Trip Requests, created 2026-02-03, Final status) uses to illustrate `requestState`, a string that the server hands to the client and gets back on retry. The tool moves a Bug work item to "Resolved". Azure DevOps custom rules demand certain fields on that transition, so the server asks the user for them through repeated elicitation requests. It accumulates context in `requestState` from round to round and runs the final update with no server-side storage.

```json
"params": {
  "name": "update_work_item",
  "arguments": {
    "workItemId": 4522,
    "fields": { "System.State": "Resolved" }
  }
}
```